After an application posts events to a Claude Managed Agents session on Amazon Bedrock (beta), the response lists the events that were successfully sent. The list sits in a field called `data`, and each entry in it has the type `BetaManagedAgentsBedrockInputEvent`. The request that produces this response is the Send Events call, POST `/anthropic/v1/sessions/{session_id}/events`, where `session_id` names the target session. The wrapper object around that array is named `BetaManagedAgentsSendBedrockSessionEvents`.